The Positioning Map is a tool in the competitive-brief skill of the marketing plugin in Anthropic's knowledge-work-plugins repository. It plots competitors on a 2x2 matrix whose axes are the two most important dimensions for the user's market. Once competitors are placed, the skill directs Claude to identify which quadrant is underserved or where the user's differentiation is strongest.